**What's inside `jwks` and `poll_status` on a federation issuer?**

*I expected `jwks` on a workload identity federation issuer to be a plain URL string. Is it? And what does `poll_status` hold?*

Both are objects. In the Claude API's example response for the beta Archive Federation Issuer endpoint, `jwks` has `type` `"discovery"` along with `ca_cert_pem` and `discovery_base`. The `poll_status` object holds `consecutive_failures`, `last_fetched_at` and `next_poll_at`:

```json
{
  "jwks": {
    "type": "discovery",
    "ca_cert_pem": "ca_cert_pem",
    "discovery_base": "discovery_base"
  },
  "poll_status": {
    "consecutive_failures": 0,
    "last_fetched_at": "2019-12-27T18:11:19.117Z",
    "next_poll_at": "2019-12-27T18:11:19.117Z"
  }
}
```

The related `jwks_polling_disabled_at` timestamp sits at the top level of the `BetaFederationIssuer` object, outside these two.